**Q: Aren't `"disabled"` and `"between_tools"` just two names for turning Claude's thinking off?**

No, they are distinct settings in the Claude API:

```
thinking: {type: "disabled"}        // turns thinking off
thinking: {type: "between_tools"}   // turns off up-front thinking
```

Because they differ, the Models API reports them separately in each model's `capabilities` object, as `thinking.types.disabled` and `thinking.types.between_tools`. Each has a `supported` value. When it's `false`, the model rejects that type with a 400 error. When it's `true`, the model accepts the type, though a request can still be refused for another reason. One example is pairing the setting with an effort level that the model doesn't allow alongside it. Check the entry matching the type you plan to send, then check your effort level too.